**Q: I assumed everything was wiped when Claude for Government Web shut down. A few of our staff never copied their old chats over, so those are gone now, right?**

They aren't gone. Although Claude for Government Web is retired and users can't open it anymore, Anthropic keeps the conversations, projects, and files from it. The purpose is to let users bring them over with the Claude for Government Web import. Each of your staff members runs that import personally, after signing in with their work account and once their Claude Desktop app is up to date. Be aware that the import leaves out some data, such as files that a user added to a colleague's project. To learn how long the data is kept, ask your Anthropic representative.